Invented rejection reasons are forbidden by the hiring-screener skill in Anthropic's small-business plugin. The skill calls such a reason a lie that the candidate can sometimes check, notes that in a mid-size town these lies circulate, and says they invite an argument the owner never needed to have. A decline drafted under the skill should take one of two honest forms: a true and useful reason, or no reason at all, delivered kindly.